Months-long mentoring threads in a novel-writing coach have grown unwieldy, so its developer rewrites old chapter discussions into a short recap and splices it into the history. That splice edits messages already sent, and on a model with preserved thinking (where replayed `thinking` blocks are checked against the conversation before them) the recent reasoning stops verifying.

On-demand compaction on the Claude API, in beta as `compact-2026-09-04`, is the append-only alternative. It suits background compaction, which summarizes while the chat continues, and keep-tail compaction, which summarizes older messages and keeps recent turns. The request field is:

```json
"compaction": {"type": "summarize"}
```

This form, in which thinking in the kept turns stays valid, exists on the Claude API, Claude Platform on AWS, Google Cloud Vertex AI, Microsoft Foundry and Claude in Amazon Bedrock (`bedrock-mantle`). Supported models differ by platform.